**Q: Async tools in the Ruby SDK: which version, and what are the names?**

Async tools arrived in Anthropic Ruby SDK (anthropic-sdk-ruby) 2.19.0, released 2026-12-09. The release added three pieces for them: a `status` field on tool results, the `wait_20261101` tool, and `capabilities.async_tools`.

Claude Managed Agents got related additions in the same version. Sessions and deployments gained `async_tools`, and custom tools gained `permission_policy`. Keep the locations straight when you look for these names: `status` belongs to tool results, the Managed Agents `async_tools` belongs to sessions and deployments, and `permission_policy` belongs to custom tools. If your installed SDK is older than 2.19.0, upgrade before using them.